**Q: In Python I give the SDK a function that fetches Okta tokens. How does the `ant` command-line tool get them?**

It gets them from a file. For Workload Identity Federation (WIF), which trades an Okta JWT for a short-lived Anthropic access token, write the Okta token to a file and point the environment variable `ANTHROPIC_IDENTITY_TOKEN_FILE` at it. The `ant` CLI rereads that file on each exchange, so whatever token is in it at that moment is the one used. Okta places no token in your environment for you, which means keeping the file current is your task: for a long-running shell, set up a timer that requests a new token from Okta and refreshes the file.